Claude's Slack costs at a game studio climbed last month, and the producer, Yuki, can't tell why. Perhaps people are asking more questions, perhaps a recurring job is heavy, or perhaps Claude is jumping in unasked.

The Claude Tag analytics page at `claude.ai/analytics/claude-tag` is built to show which kind of work is driving spend. It splits channel spend into four categories:

* **Engaged**: threads where someone @-mentioned Claude, replied to it, or asked it for a reminder
* **Proactive**: work Claude picked up or began on its own before being addressed
* **Scheduled**: recurring scheduled work
* **Monitoring**: Claude reading the channels it belongs to, which isn't billed

Yuki can compare the shares for the period she picks. They are approximate, so exact amounts come from the invoice.